**One watermark column or two?** *I sync both Safety Cases and Safety Notices and want a tiny state table.*

Two, because Claude Platform's Safety Cases API (beta) polls them on different timestamps.

For Safety Cases, save the largest `updated_at` you've read and send it back as `updated_at[gte]` on the following run. Omit that parameter on the very first run.

For Safety Notices, which are Anthropic's messages about your cases or organization, call `GET /v1/compliance/review/notices` with `created_at[gte]` and `order=asc`, and save the largest `created_at` you've read. Notices never change, so they have no `updated_at` field and no `order_by` option. The filter and sort settings from your Safety Cases query don't carry over to them.